**Q: Which litigation-legal commands handle outgoing demand letters and depo prep, and what do I get from each?**

For a letter you are sending, the litigation-legal plugin (anthropics/claude-for-legal) has `/litigation-legal:demand-draft`. It drafts the demand with a privilege / FRE 408 (Federal Rule of Evidence 408) gate, produces .docx output, supplies a post-send checklist, and offers to create a matter.

For depositions, use `/litigation-legal:deposition-prep`. It builds a deposition outline made up of documents, topics, impeachment and exhibits, all tied to the case theory, meaning the story of why your side wins. Both commands produce drafts that a lawyer is expected to review and verify.